**Endpoint pricing premium on Google Cloud (Google managed)**

Multi-region endpoints (`"us"`, `"eu"`) and regional endpoints (a single region such as `"us-east5"`) cost 10 percent more than global endpoints on Claude Models on Google Cloud (Google managed). The premium applies to Claude 4.5 and later models. In the case of regional endpoints, it reflects the infrastructure costs of dedicated regional capacity. The global endpoint, selected with the region value `"global"`, is the baseline for the comparison.